One encrypted value is enough to tie a webhook endpoint to your key. For example, sending an update to an older endpoint encrypts its `name` and `description` with the default workspace's customer-managed encryption key, and the endpoint now depends on that key even though its signing secret was never replaced. If Anthropic later can't use the key, event deliveries and Admin API requests that need it fail, the requests usually with a `500`. This is how organization webhooks behave in beta on the Claude API.